LiteLLM's `reasoning_effort` parameter is ruled out for the tau2-bench sweep in Anthropic's eval-audit-and-sweep skill. The skill's tau2-bench reference explains that the parameter maps to `thinking.type.enabled`, a setting that Opus-4-7 (`claude-opus-4-7`) rejects. The sweep reaches its models through LiteLLM, but it passes thinking and effort directly, as the `thinking` and `output_config` arguments merged into the agent's `generate(...)` calls.